**Q: Next-step field still says "send pricing." Pricing went out. Flagged?**

Yes, provided a later email shows that pricing was sent. That is one of the two examples given for the next-step check in `crm-autopilot`, a skill in Anthropic's small-business plugin. The check asks whether HubSpot's `hs_next_step` field still reflects what was agreed in the latest email or meeting. The other example is a blank field when a recent meeting explicitly set a next action. In either case the skill tells Claude to propose a new value, or a blank if the step is completed, with the current and proposed values shown side by side.